The "Checklist before shipping" closes the security reference of Anthropic's `build-mcpb` skill and lists six items for a local MCP server. Every path parameter goes through a containment check. There is no `exec()` or `shell=True`, only `execFile` or array argv. Write and delete tools are split from read tools, with `readOnlyHint` and `destructiveHint` annotations set. File reads, listing lengths and search results have size caps. Secrets are never logged or returned in tool results. Finally, the server has been tested with adversarial inputs: `../../etc/passwd`, `; rm -rf ~` and a 10GB file.